The `triage-nda` skill screens incoming non-disclosure agreements as part of the Legal plugin in Anthropic's knowledge-work-plugins repository. It gives Claude an instruction for NDAs that are part of a larger agreement, and its example is a confidentiality section in an MSA. In that situation Claude is told to note that the context of the broader agreement may affect the analysis.